**Q: Building a model dropdown that greys out anything without MCP connector support. Which 5-generation entries stay enabled?**

The MCP connector (beta), which links the Claude Messages API to remote Model Context Protocol (MCP) servers, supports thirteen Claude 5-series models. Keep these enabled:

* Fable: `claude-fable-5-2`, `claude-fable-5-1`, `claude-fable-5`
* Mythos: `claude-mythos-5-2`, `claude-mythos-5-1`, `claude-mythos-5`
* Opus: `claude-opus-5-6`, `claude-opus-5-5`, `claude-opus-5`
* Sonnet: `claude-sonnet-5-6`, `claude-sonnet-5-5`, `claude-sonnet-5`
* Haiku: `claude-haiku-5-5`

Leave `claude-mythos-preview` enabled as well. It has no 5 in its ID, so a filter that matches on the version number would miss it, but the connector supports it. Haiku is the one family with a single 5-series entry.